`DocumentBlockParam.builder()` in the Claude Java SDK accepts document content by three routes. A `Base64PdfSource` given to `.source(...)` supplies the PDF as base64 data, a `UrlPdfSource` given to the same method points to a PDF URL, and `.fileSource(id)` refers to a Files API file by its ID.

```java
DocumentBlockParam.builder()
    .source(Base64PdfSource.builder().data(base64String).build()).build();
DocumentBlockParam.builder()
    .source(UrlPdfSource.builder().url("https://...").build()).build();
DocumentBlockParam.builder().fileSource(id).build();
```